Prompt caching was used for the zoom runs in the Claude Cookbook's cost measurements of its zoom tool, taken on 2026-07-19 with claude-fable-5 and claude-sonnet-5 on the Chartography chart-reading benchmark. The no-tool runs were single uncached calls, because caching does not apply to one-shot requests. One call in the zoom loop, the wrap-up call, misses the cache, so an optimized client runs slightly cheaper than the reported costs.